Reading or changing one specific clinical note in the Zoom Healthcare API goes through a single path, `/clinical_notes/notes/{noteId}`, and the HTTP method decides the action. According to `healthcare.md` in the partner-built Zoom plugin for Claude (Anthropic's knowledge-work-plugins repository), GET retrieves the note and PATCH updates it. The retrieval, summarized as "Get a Clinical Note", has the operation ID `GetaClinicalNote`, while the update, summarized as "Update a Clinical Note", is `UpdateClinicalNote`.